Most agent sessions at a used-textbook exchange come from one chatty bot that reformats listing titles. A handful come from the agents that negotiate buybacks, which are the ones the team cares to have examined. Paying to review all that title formatting every day feels wasteful to the platform's administrator.

Risk detection in self-hosted Claude Managed Agents gives her a direct control: an administrator can select fewer agents to review. She keeps the buyback agents selected and leaves out the title bot. Because each review is a Claude Haiku 5.5 call billed by the server's inference provider, narrowing the set of agents reduces spend.

A second control works alongside that choice. Checks stop at a daily spend limit of $2,000 USD at list prices. To see the effect of her selection, she reads the last completed check's cost on the **Risk detection** page.